**Q: How would my code even know that the agent has gone quiet? Should I run a timer? I've never built this before and I'm using Claude Sonnet 5.5.**

**A:** Anthropic's example "Reminding a quiet agent to send progress updates" counts steps. Your application tallies the silent tool-calling steps, meaning those in which Claude wrote no progress update (a short note introducing a tool call), and then sends a turn-scoped system message that asks for one.

Counting requires recognizing updates in Claude API responses. With `display: "updates"` and the `thinking-display-updates-2026-08-18` beta, every `thinking` block that has text is an update. On Claude Sonnet 5.5, `type: "between_tools"` gives the same rule with no beta. `display: "summarized"` is a poor fit, because nothing there tells updates from reasoning. On this model, shorter remarks stay `text` blocks.